Counsel for a software publisher has to decide how threatening a demand letter should sound: name the remedies outright, or leave room to talk? The cease-desist skill in the ip-legal plugin, from Anthropic's claude-for-legal repository, ties the answer to the enforcement posture, the stance recorded in the plugin's practice profile as aggressive, measured or conservative.

The skill's rule is that consequence language matches posture. An aggressive cease-and-desist letter threatens specific relief: an injunction, statutory damages under 15 U.S.C. §1117 / 17 U.S.C. §504, and attorneys' fees. A measured letter says "we reserve all rights." A conservative letter says "we'd like to discuss before considering further steps." This wording fills part 10 of the draft, the consequences of non-compliance. A matter-level override in `matter.md` beats the practice default.